Section 5 of the Individual Contributor License Agreement v2.2 for Anthropic's k12-teacher-skills project is called "Original Creation". The Contributor makes two representations there. The first is that each Contribution is their original creation, with a pointer to section 7 for submissions on behalf of others. The second is that their submissions include complete details of any third-party license or other restriction, including but not limited to related patents and trademarks, of which they are personally aware and which is associated with any part of the Contributions.